Incorrect tool result formatting is the most common cause of missing parallel tool calls on the Claude API. A parallel tool call is one of several `tool_use` blocks that Claude emits in a single assistant turn. When the conversation history returns the matching `tool_result` blocks in the wrong shape, that history "teaches" Claude to avoid calling tools in parallel. The typical mistake is a separate user message for each result, where one user message should hold all of them.